Export, review, publish: that is the order for moving a personal plugin from your Claude account toward Anthropic's directory. You begin by requesting the plugin from Claude in folder form. Next comes a look over its README and its manifest, the `plugin.json` file. Finally, the folder goes to a GitHub repository that is public, and you make the submission. These three steps are the submission path for a plugin built with Create with Claude in claude.ai or the Claude desktop app, since such a plugin can't be submitted while it lives only on the account.